# What the Claude Security GitHub Action Trusts and Ignores

Anthropic's Claude Security GitHub Action runs vulnerability scans on GitHub-hosted Linux runners. Several of its rules follow from what it relies on and what it declines to load.

The action trusts earlier runs of its own workflow, and it changes the runner that it works on. For those two reasons, steps and jobs that have nothing to do with the scan belong in a different workflow. A related rule is that every `actions/checkout` step gets `persist-credentials: false`.

The scan, for its part, ignores the Claude Code configuration around it. It loads none of the repository's settings, hooks, skills or MCP servers. It loads no `CLAUDE.md` file, and a managed one is no exception. Remote managed settings and policy limits do not reach it either.

The steps around the scan sit outside its sandbox, which matters for the Claude GitHub App. The action works without any GitHub App. If the Claude GitHub App is installed and the job has `id-token: write`, a step outside the sandbox can obtain that App's token, which is able to write to the repository. Anthropic therefore advises installing the App only when another Claude feature calls for it.